A platform administrator scripts her organization's setup in C#. Two chores remain manual: configuring where monitoring data is sent and then checking that setup, and adjusting how much traffic each workspace may send.

The Admin API covers both, in two releases of the Anthropic C# SDK. Version 12.56.0 (2026-10-14) added telemetry destinations to the Admin API, together with a telemetry destination test endpoint, so her script can work with a destination and then test it. Version 12.59.0 (2026-10-20) added workspace rate-limit updates to the Admin API, which handles the second chore. If she only needs telemetry destinations, 12.56.0 is the first version with them. To automate both chores with one package version, 12.59.0 is the earliest that follows both additions.